**I heard thinking can't be switched off on any Opus 5 model. True?**

*Someone told me the whole family forces it, so I never tried.*

That holds for Claude Opus 5.5 and Claude Opus 5.6, but Claude Opus 5 itself is different. Opus 5 thinks by default, and the Claude API lets you turn that off with `thinking: { type: "disabled" }` on one condition: the effort, set in `output_config.effort`, must be `high` or lower. That means `low`, `medium` or `high`.

These two fields form a valid pair in a TypeScript `client.messages.create` request to Opus 5:

```typescript
thinking: { type: "disabled" },
output_config: { effort: "medium" },
```

Raise the effort to `xhigh` or `max` while thinking is disabled, and Opus 5 returns a 400.